**Q: `MessageAccumulator` in Anthropic's Java SDK: which calls, in what order?**

There are three calls for this helper, which rebuilds a full `Message` from a streamed Claude response. Get an instance from the static `MessageAccumulator.create()` before you open the stream. Pass every `RawMessageStreamEvent` to `accumulate(event)` as it comes through. Once the stream has finished, call `message()`.

```java
MessageAccumulator messageAccumulator = MessageAccumulator.create();

try (StreamResponse<RawMessageStreamEvent> streamResponse =
         client.messages().createStreaming(params)) {
    streamResponse.stream().forEach(event -> {
        messageAccumulator.accumulate(event);
    });
}

Message message = messageAccumulator.message();
```

In this snippet, `client` is a synchronous `AnthropicClient` and `params` is a `MessageCreateParams`. If the object you want to end up with is a `BetaMessage`, switch to `BetaMessageAccumulator`, which is used in the same manner.